**Seeing fast mode in Claude Code telemetry**

Teams that collect OTel events and trace spans from Claude Code gained a way to see fast mode in that data with version 2.1.41 (February 13, 2026). This came six days after version 2.1.36 (February 7, 2026) had opened fast mode to Opus 4.6. The attribute to look for on events and spans is `speed`.